A solutions architect is sketching a step that would turn loose feature requests into something definite before an AI agent starts writing code, and she wants to know what a working example does. CodeRabbit, an AI code review platform, inserted a planning system in front of code generation, as Anthropic described on May 27, 2026. The system coordinates multiple Claude models to analyze the requirements and surface assumptions. It then produces a structured execution plan that defines two things: what should be built, and what constraints it needs to satisfy. CodeRabbit built it because vague prompts force a coding agent to fill gaps with whatever it considers plausible, and that guess often diverges from the developer's intent.